Farida saves a daily snapshot of security results for several Claude organizations that her IT team manages. Her workaround for labelling them is to stamp each file with her laptop's clock and a name typed by hand, which has already caused one mix-up.

The Compliance API response from `GET /v1/compliance/organizations/{organization_id}/security_posture` carries both labels at its top level. `evaluated_at` is a date-time string giving the time at which every control was evaluated, so a single timestamp covers the whole `controls` list. `organization_id` is a string holding the organization's UUID. Controls are evaluated at the time of the request.

```json
{
  "evaluated_at": "2025-03-12T18:22:41.123456Z",
  "organization_id": "a1b2c3d4-e5f6-4789-a012-3456789abcde"
}
```

Farida can key each snapshot on this pair of fields. `evaluated_at` is separate from `attested_at`, which sits inside a control's `attestation` and says when a person's sign-off was made.